If plugins stored in `~/.claude/skills/` or a project's `.claude/skills/` (folders carrying a `.claude-plugin/plugin.json`) stop loading after an administrator sets a marketplace allowlist in Claude Code managed settings, the allowlist may lack one line. Any `strictKnownMarketplaces` list without it disables these skills-directory plugins. Plain skills, meaning a `SKILL.md` with no such manifest, aren't subject to the allowlist. Unless `strictPluginOnlyCustomization` locks a customization type, which blocks the plugins regardless, the fix is to add this entry to the list:

```json
{ "source": "skills-dir" }
```